An operations manager at an airline remembers an all-at-once system switch that failed and erased a month of effort. He will approve the next attempt only if a mistake stays small.

Anthropic's approach to COBOL modernization executes one component at a time, with validation at each step. AI does three jobs here. It translates COBOL logic into modern languages, creates API wrappers around legacy components that stay in place, and builds the scaffolding to run old and new code side by side during the transition. Each step either succeeds and gets validated, or fails and gets corrected while the scope is small. Anthropic says this means no massive changes are in flight where failure would mean rolling back weeks of work, and that passing tests give the team confidence to take on progressively more complex parts.